A dropdown menu in an internal admin panel at a furniture manufacturer lets staff pick which Claude model drafts assembly instructions. Its options were typed in long ago, and the developer refreshing it wants a list of the models worth planning a move to, without relying on recollection.

Anthropic documents five latest Claude models as migration targets, meaning models that an application can be moved to from a previous Claude version:

- Claude Fable 5.2
- Claude Mythos 5.2
- Claude Opus 5.6
- Claude Sonnet 5.6
- Claude Haiku 5.5

Each has migration guidance on Claude Platform. Claude Opus 5.6, Claude Sonnet 5.6 and Claude Haiku 5.5 have one guide apiece, and Claude Fable 5.2 and Claude Mythos 5.2 are covered together in one. The developer plans around these five names, copying each version number exactly, since the numbers differ across the model families.